**Freeing memory without abandoning the conversation**

Once a Claude Code session's heap exceeds 2.5GB and the critical memory usage warning shows, there are two ways to release memory. Outside fullscreen rendering, the `/compact` command does it. The other way is a restart, which moves the work to a fresh process. To pick the same conversation back up in that new process, launch Claude Code with `claude --continue`.